**Troubleshooting: an installed Claude Code plugin's files aren't where you expected**

*Symptom.* A plugin is installed in Claude Code, but you can't find a copy of its files among the installed versions in `~/.claude/plugins`.

*Background.* `~/.claude/plugins` holds cloned marketplaces, installed plugin versions, per-plugin data, and the install record `installed_plugins.json`. The `claude plugin` commands manage this directory. Where a particular plugin's files end up depends on how the plugin was installed.

*Check 1: the plugin came from your claude.ai account.* Synced plugins download into their own subdirectory, `~/.claude/plugins/synced/`.

*Check 2: the marketplace uses a `command` source in link mode.* With this kind of source, a command prints the directory that holds the plugin. In link mode Claude Code stores links in `~/.claude/plugins` and makes no copy, so the real files stay in the directory the command prints. A `command` source requires Claude Code v2.1.229 or later, so confirm your version if the marketplace relies on one.

*Check 3: you added the marketplace from a local path.* When such a marketplace lists a plugin by relative path, the plugin loads in place from its source directory and not from a cache copy. Look in the source directory.

*Related surprise: unfamiliar files elsewhere in `~/.claude`.* The directory holds more than configuration and plugins. Claude Code also writes transcripts, prompt history, file snapshots, caches, and logs there as you work.